What does an individual developer need in hand to pay Anthropic for Claude API usage on a standard account? A card from a major issuer will do, since standard accounts accept major credit cards. The developer manages payment methods in the Claude Console at `platform.claude.com/spending/billing`, the same Billing page used for purchasing credits.